The search-strategy skill in Anthropic's enterprise-search plugin classifies a user's question into one of seven query types, and the type determines the search strategy. Each type comes with an example question:

- Decision: "What did we decide about X?"
- Status: "What's the status of Project Y?"
- Document: "Where's the spec for Z?"
- Person: "Who's working on X?"
- Factual: "What's our policy on X?"
- Temporal: "When did X happen?"
- Exploratory: "What do we know about X?"